**Q: Signed contracts trickle in all week. Can Claude pick up the new ones without me rerunning things by hand?**

Yes, with a scheduled task in Claude Cowork. Ask Claude to set one up, or open Scheduled in the sidebar. If you've saved your extraction workflow as a customized contract-to-ledger skill, a prompt like this works:

```
Set up a scheduled task for every weekday at 5pm: run the contract-to-ledger skill on any executed contract added to Revenue/Intake since the last run, append to the intake sheet, and post the exception list to #revenue-ops.
```

Each weekday at 5pm, the task extracts ASC 606 fields from newly added contracts, appends them to the intake sheet and posts the exceptions to #revenue-ops.